Imagine a pipeline that tags product reviews with a Haiku model and summarizes them with a Sonnet model, where both steps must return JSON matching a schema. For the tagging step, Claude Haiku 4.5 and Claude Haiku 5.5 can do this. For the summary step, the choices are Claude Sonnet 5, 5.5 and 5.6, plus the earlier Sonnet 4.6. These models support structured outputs in the Claude API, which means `output_config.format` for responses and `strict: true` for tool inputs.